**Email to a workshop host: keeping a weekend of Claude API experiments affordable**

Hi Dana,

You asked how to stop forty attendees from running up the bill on your Build tier organization. The tier's own monthly spend cap is $1,000 USD, and you can set a lower ceiling yourself.

Open Spend limits in the Claude Console at `platform.claude.com/spending/spend-limits`. Beside your organization's **Monthly spend limit** you will find **Adjust limit** or **Set limit**. Click it and type the new value. The number cannot be higher than your current tier's cap.

Tell attendees what reaching the limit looks like, because it resembles a coding mistake. Requests come back as HTTP 400 with error type `invalid_request_error`. The wording gives it away: the message begins `You have reached your specified API usage limits`. If the limit that was reached belongs to a workspace, it begins `You have reached your specified workspace API usage limits` instead. Anyone using Claude Code may see something else, since limits on the Claude Code workspace are checked separately and requests over that workspace's limit can get a 429 with a `retry-after` header.

The 400 message also says when access resumes. If it lands mid-demo, you don't have to wait for that time: raise the limit or remove it, and access comes back sooner.

Two more pages are worth bookmarking. `platform.claude.com/spending/rate-limits` shows your current rate limits, which govern traffic per minute rather than monthly cost. `platform.claude.com/spending/api-usage` is the Usage page, where the group working on prompt caching can monitor its cache hit rate. If you would rather read limits or set workspace limits from a script, use the Rate Limits API.

Good luck on Saturday.